Arjun, a machine learning engineer, exports his LLM gateway variables by hand in each terminal. One Claude Code background session now replies only with "No LLM gateway", naming `~/project` and the ID `abc12345`.

The session lacks the gateway's address because it was opened from another folder. In a terminal where the gateway variables are exported, he moves to the named folder and runs the command from the message:

```bash
cd ~/project
claude respawn abc12345
```

The session restarts from its saved conversation. One condition can still block the fix: the gateway reaches the session only when the supervisor for background sessions was itself started from a shell that exported the same gateway. If it wasn't, Arjun restarts the supervisor from this terminal and runs the respawn command once more.